**Exiting Claude Code right after a rewind**

Quitting Claude Code after rewinding, and before sending your next prompt, can bring the rewound messages back. Restored files are unaffected and remain in the state the rewind put them in. To drop the returned messages, open the rewind menu in that session with `/rewind` and pick the same prompt you went back to earlier. Make sure to send Claude a prompt before exiting this time. The menu option that removes the messages is **Restore conversation**.